**Q: I was told the Claude Desktop 3P telemetry export is anonymous and never contains anything users typed unless we enable content capture. True?**

Not quite, on both counts. By default, the export from Claude Desktop on third-party (3P) includes session metadata (event names, durations, token counts, result counts, errors) and leaves out message content. It isn't anonymous, though: it identifies the signed-in user. In Claude Desktop 20.12914.0 or later, it also carries a project ID.

Two kinds of records can carry text from the user even when content capture (`otlpContentCapture`) is off. Skill scan records, exported if you turn on skill scanning, have summaries that can quote the skill. Ratings of Claude's replies, in 20.3155.0 or later, include the comment that the user typed.

Incognito chats are excluded: the export carries nothing about them.